An agricultural software team hosts crop-report agents that call Claude through AWS. Their existing agents run normally, but an agent that names a model released after their server version can't be saved. The error reads `model is not supported`.

With `inference.provider` set to `bedrock`, a self-hosted Claude Managed Agents server usually finds a newer model in Amazon Bedrock's model list. If it can't read that list, it may not find the model, and the save fails. The team has two things to check: the list permissions and the `inference.list_models` setting. A change to a setting is followed by a restart of the servers.

Should the team prefer to use the model without the list, a model entry in the server's settings does that. If the list is readable and the error persists, Amazon Bedrock may list the model under another ID, which is fixed by mapping the ID.